An events company has its planners working with Cowork in the cloud and with Claude Tag. A developer building a transcript browser on Anthropic's Compliance API hard-coded a label saying that every transcript expires after 6 years, having seen that number for sessions on laptops.

The label is wrong for these products. The Compliance API distinguishes two kinds of session transcript. Local session transcripts come from users' machines and are stored for 6 years by default. Remote session transcripts come from Cowork in the cloud and from Claude Tag, and they have no default retention period.

The developer should drop the 6-year label for anything that originates in Cowork in the cloud or Claude Tag and treat the two kinds separately in the browser. Anthropic's "Retention and deletion" documentation is the place to read how remote transcripts are kept and removed.